Writing unit tests for a key-management dashboard, QA engineer Oluwaseun needs a realistic fake record for one Claude key so that his tests can run offline. He is unsure what the simple text fields should look like.

His dashboard calls Retrieve API Key, the endpoint of Anthropic's Admin API at `GET /v1/organizations/api_keys/{api_key_id}`, which requires an Admin API key and returns an `APIKey` object. The endpoint's example response gives him values to copy. This excerpt shows five of its fields:

```json
{
  "id": "apikey_01BcDeFgHjKmNpQrStUvWxYz",
  "key_type": "user",
  "name": "Developer Key",
  "status": "active",
  "type": "api_key"
}
```

In the example, the object's `type` is `api_key`, and the `id` begins with `apikey_`. `key_type` is a separate field from `type` and holds `user`. Oluwaseun treats these as sample values from one response, not as a full list of possibilities.